**`parse(stream=)` gives way to `messages.stream()`**

`parse(stream=)` is one of two streaming patterns that break in the `anthropic` Python SDK 1.x. Its replacement is `messages.stream()`. The other pattern is an `isinstance` check against `Stream`, which cannot stay as written in 0.x and has to be retargeted. Both count as required edits for a Claude API project, with no owner decision involved.

```python
parse(stream=...)         # 0.x, breaks on 1.x
messages.stream(...)      # 1.x replacement

isinstance(obj, Stream)   # retarget on 1.x
```